EDEN-Immunogenicity is the vaccine target prioritisation capability of the EDEN by Basecamp Research connector for Claude. It predicts the probability that a protein-coding antigen will trigger an immune response. The prediction uses embeddings, meaning numerical representations, from EDEN, Basecamp Research's biological foundation model. Basecamp Research reports an AUROC (area under the receiver operating characteristic curve) of 0.85 on external validation data. The capability is for research use only.